The `attachments` component is the media component of a Zoom Team Chat message card, and it shows an image with an optional link. In the Zoom plugin's message card reference, part of Anthropic's knowledge-work-plugins repository, `img_url` points to the image and `resource_url` gives the link target. An `information` object contains `title` and `description`, each of which is an object with a `text` field.

```javascript
{
  "type": "attachments",
  "img_url": "https://example.com/image.jpg",
  "resource_url": "https://example.com/full-page",
  "information": {
    "title": { "text": "Image Title" },
    "description": { "text": "Click to view" }
  }
}
```